A wedding stationer expects that asking for generative art works like ordering from a catalog: pick spirals, waves or dots, and the program draws them. Anthropic's algorithmic-art skill, a set of instructions for Claude in the anthropics/skills repository, rejects that approach in one sentence: "The algorithm flows from the philosophy, not from a menu of options."

The philosophy in question is the algorithmic philosophy, a written manifesto Claude produces before coding. The skill marks it as critical that this document dictate what to build. When turning to p5.js, Claude is told to avoid thinking "which pattern should I use?" and instead think "how to express this philosophy through code?"

The skill adds that the conceptual essence should inform creative and original choices, so that Claude builds something expressing the vision for this particular request.